**Review notes: a proposed dataset for fine-tuning Claude on legal summaries**

A team plans to fine-tune Claude through Amazon Bedrock, currently the only route to fine-tuning it, to improve its contract summaries. Their proposal reads: "Take a random sample of Claude's past summaries, fix typos, save the edited summaries, train once." The reviewer left three comments.

**Comment 1: choose examples by failure.** The process begins with identifying errors, so a random sample is the wrong starting point. Collect the instances where Claude's summaries were inadequate. Typical cases are a critical legal detail left out, context misunderstood, or unsuitable legal terminology. The dataset is then compiled from these problematic examples.

**Comment 2: keep the originals.** Saving only the edited summaries drops half of the data. The dataset should hold the original legal documents alongside your corrected summaries so that Claude learns the behavior you are after. Corrections should also address the error you identified: if a summary missed an indemnification term, the corrected version should include it. Fine-tuning retrains the model on this dataset and changes its weights and parameters, and that retraining is what helps it meet your domain's requirements and your standards for a summary.

**Comment 3: plan for more than one round.** "Train once" treats fine-tuning as a single event. As Claude keeps summarizing, new underperforming cases can be added iteratively. That continuing feedback is what produces, over time, a model highly specialized for the team's legal summarization work.